A local viewer for a Claude Platform session is available from the Anthropic CLI (`ant`), and its URL and how long it lasts are both subject to rules that a user should expect to apply. To get it, start from the interactive session command `ant beta:sessions connect`, which has the beta prefix, and pass it the `--web` flag.